Claude for Government Desktop is the Anthropic application in which public sector teams can use Claude Code and Claude Cowork, both in public beta as of July 7, 2026. Anthropic says that it is built on the same application that its commercial customers use. Delivery takes place through a FedRAMP High authorized environment.